**`401 authentication_error` from a replaced access token**

`401 authentication_error` is returned when a request presents a Linked billing customer's earlier access token a few minutes after that customer's OAuth tokens were refreshed. A refresh issues a new access token and a new refresh token, and the old access token stops working within a few minutes. Sending the old token after that delay serves as a check that it has been retired. This behavior is part of Claude Platform OAuth, a Beta Service.